**We fixed our server after the Inference hooks circuit breaker tripped. Are we stuck waiting for Anthropic's recovery probe, or can someone switch things back on?**

You don't need to wait. An Owner of your Claude Enterprise organization can turn **Enforce verdicts** back on whenever they choose.

The circuit breaker stops enforcement after sustained webhook failures from your AI security server, the service that returns allow or deny verdicts. Left alone, Anthropic starts sending a test prompt 3 minutes after the trip, at most about once per minute, and resets the breaker on a valid verdict.

Watch for one interaction: configuration changes made by an Owner stop those automatic checks. If an Owner edited the configuration during the incident, don't count on the probe. Have an Owner re-enable **Enforce verdicts**.